**The Claude curriculum for the Advantage Solutions pilot**

Tenex, an AI transformation firm, helped design the curriculum for the 150-person Claude pilot at Advantage Solutions, a North American retail services company. Anthropic's case study lists three levels. The 101 level was an orientation on chat. The 201 module covered Claude Cowork for multi-source workflows, and the 301 module covered Claude Code.